Passing `include_default=true` to the List Workspaces endpoint on Claude Platform is the only way to have the default workspace in its results. This matters when gathering IDs for the Rate Limits API workspace endpoint, `/v1/organizations/workspaces/{workspace_id}/rate_limits`, which reads one workspace per request. Workspace IDs can also be looked up by hand under Workspaces in the Claude Console, at `platform.claude.com/settings/workspaces`.